Priya, a product manager at a logistics startup, needs three things from Claude this week: a board deck, a mockup of a new tracking screen and a clickable prototype. She wonders which of them will pick up the company's look, and where the team's real buttons and cards will appear.

Her company's design system in Claude, its written record of brand decisions, covers all three kinds of work, but not in the same way. Colors, type styles and fonts apply to decks, designs and prototypes alike. The team's real components can be used in designs and prototypes, provided the design system includes them. Priya's deck therefore gets the brand's palette and type, while the tracking screen and the prototype can also be built with the actual components. Design systems are a beta feature for Pro, Max, Ultra, Team and Enterprise plans and are unavailable on Free.